Two legal teams, one working in Excel and one in Google Sheets, ask their operations lead how a contract review will reach each of them and whether the files will differ. In the corporate-legal plugin's `/tabular-review` skill (anthropics/claude-for-legal), which turns a batch of documents into a cited table, each spreadsheet type has its own route. For Excel, the skill uses Claude in Excel (Office agent) if it is available and falls back to `openpyxl`. For Google Sheets, it uses a Sheets MCP if available, or the Sheets API via ADC, with CSV import as the fallback. Both outputs follow the same workbook structure, which is described in `references/excel-output.md` and `references/gsheets-output.md`.